**Q: What actually happens when someone tags @claude on a PR review comment? And can it just keep going until its own PR is ready?**

A: It depends on the setup, according to Anthropic's AI-native SDLC playbook. With the claude-code-action running in the team's CI, a reviewer or author who tags @claude on a review comment gets Claude to address it and push the fix, and the PR thread records both the request and the change. In the managed Code Review service, commenting `@claude review` requests a fresh review instead.

For pull requests that Claude opened, teams wrap the loop in a custom slash command. It sweeps the unresolved review comments and failing checks, addresses them and pushes fixes until the PR is green and waiting only on code owner approval.